**Q: I broke my Claude Code mod with an edit. I assumed the previous working version keeps running in the meantime. Does it?**

Check the end of the error line. If the reason after `hooks module did not load:` ends with the following text, no version of the mod is running now:

```
; the version loaded before is unloaded
```

To get the mod back, first fix the error that the reason names. Then run this command inside the Claude Code session to load the mod again:

```
/reload-plugins
```

The advice differs for someone who installed the mod and didn't write it. In that case, ask the mod's author to fix the error.